The two session list endpoints of the Claude Compliance API are where to verify an ID after a session 404:

```text
GET /v1/compliance/apps/sessions/local
GET /v1/compliance/apps/sessions/remote
```

The first covers sessions on users' machines. The second covers cloud sessions and lets you check their `status` as well. An unlisted session has no retrievable transcript. If it was remote, it has been deleted. If it was local, it aged past retention or is no longer in an organization the key can read, so remove its ID from your queue.